`/Library/Application Support/ClaudeCode/managed-settings.json` is one of the macOS locations for Claude Code managed settings, the administrator policy for Claude Code. A configuration profile for Claude Code is another. An administrator who is about to add a key for Claude Desktop on third-party (3P) looks in these places first to learn whether the Mac already has managed settings. Claude Desktop keeps its own policy in different locations, so the check has to use Claude Code's.